# Worked example: two weather lookups through MCP sampling

A Model Context Protocol (MCP) server wants an LLM to compare the weather in Paris and London. It uses `sampling/createMessage`, which asks the client to sample a model. Sampling is deprecated as of protocol version 2026-07-28 (SEP-2577) and remains specified for at least twelve months. The client here declares `ClientCapabilities.sampling.tools`, without which it MUST reject requests that carry `tools` or `toolChoice`.

The first request holds the user's question, `"maxTokens": 1000`, `"toolChoice": {"mode": "auto"}` and one tool definition made of `name`, `description` and `inputSchema`. Suppose the reply contains two calls to `get_weather`. The server then sends these follow-up params:

```json
{
  "messages": [
    { "role": "user",
      "content": { "type": "text", "text": "What's the weather like in Paris and London?" } },
    { "role": "assistant", "content": [
      { "type": "tool_use", "id": "call_abc123", "name": "get_weather", "input": { "city": "Paris" } },
      { "type": "tool_use", "id": "call_def456", "name": "get_weather", "input": { "city": "London" } }
    ] },
    { "role": "user", "content": [
      { "type": "tool_result", "toolUseId": "call_abc123",
        "content": [{ "type": "text", "text": "Weather in Paris: 18°C, partly cloudy" }] },
      { "type": "tool_result", "toolUseId": "call_def456",
        "content": [{ "type": "text", "text": "Weather in London: 15°C, rainy" }] }
    ] }
  ],
  "tools": [
    {
      "name": "get_weather",
      "description": "Get current weather for a city",
      "inputSchema": {
        "type": "object",
        "properties": { "city": { "type": "string" } },
        "required": ["city"]
      }
    }
  ],
  "maxTokens": 1000
}
```

Three messages appear in order: the original question, one `assistant` message with both `tool_use` blocks, and one `user` message with both `tool_result` blocks. Each `toolUseId` repeats the `id` of its call, which ties the Paris result to `call_abc123` and the London result to `call_def456`. The `tools` array is sent a second time.

Of the three top-level fields, `messages` and `maxTokens` are the only ones that `CreateMessageRequestParams` requires. `tools` is optional, along with `toolChoice`, `modelPreferences`, `systemPrompt`, `includeContext`, `temperature`, `stopSequences` and `metadata`.